Priya builds a research assistant for a small investment newsletter. Her agent answers questions by searching the web, but every search fills the context window (the text a model reads at once) with pages of material it never uses. She wants to know whether anything has changed on the tool side.

On February 17, 2026, alongside Claude Opus 4.6 and Claude Sonnet 4.6, Anthropic released new versions of its web search and web fetch tools with a feature called dynamic filtering. During a web search, Claude natively writes and executes code that filters the results before they reach the context window. Anthropic says this improves both accuracy and token efficiency. For Priya, the practical step is to use the new versions of the two tools with Opus 4.6 or Sonnet 4.6, so that results are trimmed by code before the model reads them.